**Prompt caching only saves money, so I can leave the cache fields out of my Claude eval pricing, yes?**

No. Every field in Claude's `usage` data carries a price, and the estimate should include all of them. Base input and output tokens are charged at the model's listed rates. Cache writes cost more than ordinary input: 1.25× the input price. Cache reads are billed at a rate that varies by model, so look up the figure for the model you're running instead of reusing one from memory.

Check where the app runs as well. First-party Claude API prices don't necessarily apply on Bedrock, Vertex or another provider. In those cases, take the prices from that provider's rate card.